**What a Claude API eval runner writes to disk, and where**

An eval runner produces one outcome per (case, rep), meaning one trial of one test case. Three kinds of output keep those outcomes interpretable after the run ends.

**Scored rows in `results.jsonl`**

Attempts that produced a scorable output land here. Each row should record how many attempts it took. With that count, retries can be excluded from latency figures, and the difference between attempts run and attempts scored is visible in the data itself rather than only on the bill. A row might look like this, where `case`, `rep`, `score` and `attempts` are names chosen by the runner's author:

```json
{"case": "refund-07", "rep": 2, "score": 1, "attempts": 3}
```

**Unscorable attempts in `errors.jsonl`**

This sidecar file holds attempts that never yielded output to grade, each with a failure class. A timeout is one such class. The runner enforces a hard wall-clock ceiling on a case's total time, because a hung streaming connection can send keepalives indefinitely and defeat an inactivity timer, leaving the worker slot occupied. Only the ceiling on total time reclaims that slot. The attempt that it stops is recorded here as a timeout and never gets a zero.

**Trajectories**

For each (case, rep), the runner saves the complete history:

- every message
- every tool call and its result
- every error
- the grader's own inputs and outputs

The last item covers the scoring step, which the conversation alone does not show. Keeping full trajectories is the single highest-leverage habit for a debuggable eval.